**Getting the right voice and knowing what to check first**

When reviewing a design doc that Claude Cowork has drafted, it helps to know which passages deserve attention before the rest. Claude can point them out if the prompt includes the phrase "flag anything you're not confident about". A different goal is a draft with a structure and voice you already like. For that, place an example document in the working folder that Claude has been pointed at, and Claude will follow it.